**Can I opt in to another beta for one turn of a Claude message thread? It's only a header, not a body field.**

The header counts too. For message threads (beta, `message-threads-2026-08-12`), the set of betas in `anthropic-beta` is fixed at the create request. Adding or removing one later returns a 400 error with the code `thread_fingerprint_mismatch`.

These body fields follow the same rule and must be sent on every request with their create-time values:

- `model`, `tool_choice`, and `thinking`
- `context_management` and `output_config`
- `mcp_servers`, apart from each server's authorization token
- the `skills` in `container`
- the top-level `cache_control`

If you need the extra beta, send the full conversation in a new create request that includes it, and keep that same set for the rest of the new thread.